Mei builds an order-tracking backend and wants her code to send requests straight to Claude. She has two functions of her own that Claude should be able to call, and she wants to handle each round of calls and results herself. An agent that comes with file editing and command running is more than she is after.

The Client SDK fits better here than the Claude Agent SDK. It gives direct access to the Claude API from your own code, in any of the client SDK languages. The tool loop, meaning the cycle of tool calls that carries a task forward, can be handled in two ways. Mei can write that loop herself, which is what she prefers. If she later tires of maintaining it, she can let the client SDK's tool runner drive it, keeping in mind that the tool runner is in beta.